The current Claude tokenizer arrived with Claude Opus 4.7. Under it, 1M tokens corresponds to roughly 555k words, or about 2.5M Unicode characters. Models that came before this tokenizer fit about 750k words into 1M tokens, so the same token count holds fewer words on the current one. These figures are approximate and help in sizing text against a 1M-token context window.